Birdwatchers dictate rough sightings into a field-notes app, and Claude turns them into tidy journal entries. The Rust backend should show an entry as it is written and also end up holding the whole reply for the journal, without piecing it together by hand.

The Claude API Rust SDK covers both needs with `accumulate()`. Calling it makes the stream build the final message while events are still being delivered to the application. Its position in the chain matters: it comes after `create_stream(params)` and before `.await`.

```rust
let mut stream = client.messages().create_stream(params).accumulate().await?;
while let Some(event) = stream.try_next().await? {
    if let Some(text) = event.text_delta() {
        print!("{text}");
    }
}
let message = stream.final_message().await?;
```

The loop displays text as it arrives, and `final_message()` afterward returns the complete message that the stream assembled for the journal.